Seeing chat and Cowork combined in Claude means a developer has the unified Claude experience, which is the one to use for testing an MCP App (interactive UI rendered by an MCP server). It doesn't prove that the organization can use every app capability. Four of them are missing from some organizations: the side panel, entry points, app tools, and embedded websites in custom connectors. Organization access is therefore a separate check to make before development starts on one of these.